A museum audio guide team deliberately alters a conversation mid-session to test their Claude API integration, and nothing gets flagged. Their test prompts are questions like "What time do you close?"

The test targets preserved thinking's prefix check, which examines thinking blocks against the content before them. With adaptive thinking, `claude-opus-5-6` can skip thinking on an easy prompt, or on any given turn, and a session with no thinking blocks proves nothing. The test needs prompts that make Claude think, such as "How many positive integers below 500 have exactly 6 positive divisors?"

It should also confirm that the first response has a `thinking` block. In the Python SDK, given the `response` from `client.beta.messages.create` with the beta `thinking-binding-controls-2026-08-01`:

```python
thinking_blocks = sum(block.type == "thinking" for block in response.content)
assert thinking_blocks > 0
```

Later turns may still come back without thinking, so exact counts can vary.